Each time a pet-adoption site is redeployed, its logs show a few `RejectedExecutionException` errors, and some animal profiles end up without a description. The Java service writes those descriptions with asynchronous Claude requests, and its shutdown routine closes the client the moment a stop signal arrives.

With the Anthropic Java SDK, async calls should be allowed to finish before the client is closed. A call still in progress at that point can fail with `RejectedExecutionException`. The service needs to keep the `CompletableFuture` from each call and wait for all of them during shutdown:

```java
List<CompletableFuture<Message>> inFlight = new ArrayList<>();
inFlight.add(client.async().messages().create(params));

// In the shutdown routine
CompletableFuture.allOf(inFlight.toArray(new CompletableFuture[0])).join();
// Close the client only after this point
```

The routine should stop accepting new profiles first, so that no request starts between the wait and the close.